**The version pin as the control for Claude Code feature-flag defaults**

`requiredMaximumVersion` and `DISABLE_UPDATES` are the settings that keep Claude Code's built-in feature-flag defaults constant. They form the version pin, which holds developers at a tested release; `DISABLE_UPDATES` is the choice for organizations that distribute Claude Code through their own channel. The pin matters for sessions that don't fetch feature flags from Anthropic, for example those on a cloud provider or with telemetry turned off. Those sessions use the defaults of the installed version, so holding the version holds the defaults.